The bash tool, one of the built-in tools of an agent on the self-hosted Claude Managed Agents Compose stack, executes commands inside a sandbox container. Send the agent this message to check:

```text
Run `hostname` with the bash tool and tell me the output.
```

The reply is the container's name, starting with `cma-sandbox-`, which confirms that the command ran in a sandbox and not on your machine. Listing containers with `docker ps --filter label=cma-server.sandbox` shows that same container.